**I'm fairly new to this. My understanding is that with GoodMem I can either just talk to Claude or have it write code for me. Have I got that right?**

Yes, the GoodMem plugin supports exactly those two usage modes. In the first, you perform GoodMem operations directly in natural language, and Claude invokes the underlying MCP tools to create embedders, manage memory spaces, store documents and run semantic searches. In the second, you ask Claude to generate Python scripts that use the GoodMem SDK, in order to build complete RAG (retrieval-augmented generation) pipelines and retrieval applications. A request such as "Search my memories for authentication error handling" fits the first mode, while "Write a Python RAG pipeline using the GoodMem SDK" fits the second.